Claude Cowork on the web and in Claude Mobile is offered on the Pro, Max, Ultra, and Team plans, and on Team this access is in beta. Enterprise plans are handled differently: members there get Cowork on web and mobile only when an owner of the organization enables it.